**When is a one-off Claude Tag recap the right move?**

*So I logged in this morning and one thread had blown up while I slept, and honestly there's also a channel I haven't opened in days. Is this something Claude Tag handles, or is it meant for daily summaries?*

Both of your situations fit a one-off recap, which is a summary Claude Tag returns a single time. Typical cases are a Slack thread that grew to forty replies overnight and a channel you skipped for a week. For the thread, post `@Claude what got decided in this thread, and what's still open?` For the neglected channel, try `@Claude catch me up on this channel since Monday.` A scheduled daily recap suits a different problem: spending the start of every morning re-reading channels.